Getting a Zoom meeting's audio and video into storage as one merged result takes six steps with the Zoom Meeting SDK for Linux. The last two are an FFmpeg merge and the upload. FFmpeg works on YUV (video) and PCM (audio) data that the bot wrote after joining the meeting, calling `StartRawRecording`, and subscribing to audio and video. In the Zoom plugin's `meeting-sdk/linux` skill, this design is called the recording bot.